A Bash script for the Claude Code status line typically reads the JSON session data from stdin with `input=$(cat)`, extracts fields with `jq`, and prints one formatted line. `jq` is a command-line JSON parser that you may need to install. The `// 0` supplies a fallback when the field is null, and `${DIR##*/}` extracts just the folder name.

```bash
#!/bin/bash
input=$(cat)

MODEL=$(echo "$input" | jq -r '.model.display_name')
DIR=$(echo "$input" | jq -r '.workspace.current_dir')
PCT=$(echo "$input" | jq -r '.context_window.used_percentage // 0' | cut -d. -f1)

echo "[$MODEL] ${DIR##*/} | ${PCT}% context"
```